The `/brand-voice:discover-brand` command in Tribe AI's Brand Voice plugin divides platforms into two groups. Document platforms are Notion, Confluence, Google Drive, Box and Microsoft 365. Supplementary platforms are those like Slack, Gong, Granola and Figma. When only supplementary platforms are connected, Claude is told to stop and say: "You don't have any document storage platforms connected. Brand guidelines and style guides almost always live on Google Drive, SharePoint, Notion, Confluence, or Box. Please connect at least one before running discovery."